**Non-blocking errors in Claude Code hooks**

A non-blocking error is what Claude Code records when a hook fails to start, or exits with a code other than 0 or 2, such as 1, while printing plain text or nothing. The triggering action still proceeds. The exception is a hook whose failure blocks the action, for example one with its `onFailure` field set to `"block"`. When a `PreToolUse` hook fails this way and the tool call runs anyway, the terminal transcript shows a `<hook name> hook failed` notice.